**Q: Network admin here. I allowed mcp.box.com through the firewall for Claude Desktop's Box connector. That's the only host involved, correct?**

Not quite, because three hosts are required. Devices that use the Box connector in Claude Desktop on third-party inference need outbound HTTPS access to all of these:

- `mcp.box.com`
- `account.box.com`
- `api.box.com`

You have covered the first, which is the host of Box's remote MCP server at `https://mcp.box.com`. Add the other two. The Box server entry names `https://api.box.com` as its authorization server, for example. The access has to be available from the devices themselves, since each device talks to Box directly and no Box data or tokens pass through Anthropic's infrastructure.